**Claude Tag has remembered something outdated about our project. Do I need an admin to fix that?**

Not if you're in the channel. Anyone there can ask Claude Tag (Claude working in your team's Slack) what it remembers, then tell it to update an entry or forget it. For a stale project detail, a message in the channel handles it.

An Owner has a more direct route. From the ⋯ menu on a workspace's page or a channel's page, the Owner can choose `View memory files` and read, edit or delete them. Keep in mind that memory files and transcripts are separate records, so deleting a memory file leaves the transcripts in place.